# Questions and answers about Anthropic's guide "Claude for the financial industry"

**What does the guide contain?**
It covers three things. It walks through each Claude product, it offers examples from customers across the financial industry, and it gives tips on how a firm can roll out Claude internally.

**Why does Anthropic say financial executives are turning to AI?**
The foreword describes executives under pressure on margins, on talent and on regulation. Anthropic says they are embracing AI technology for faster, better answers, and that AI is rapidly transforming financial services.

**Which outside data does the foreword use on generative AI?**
It cites a survey from NVIDIA dated 2026. In that survey, 61% of financial services firms were using or assessing generative AI, with 89% reporting that AI had increased revenue while lowering costs. These numbers are NVIDIA's findings, and Anthropic quotes them as context for the guide.

**Does the 61% figure mean that 61% of firms had deployed generative AI?**
No. The NVIDIA figure combines firms that were using generative AI with firms that were assessing it.

**What are financial services organizations doing with Claude?**
Anthropic names six kinds of work: research, deal work, analysis, claims, model reviews and reporting. The list ends with "and more," so Anthropic does not present those six as the complete set of uses.